Lena supports the design division of a company on Claude Enterprise and holds an Admin API key with the `read:plugins` scope. Curious about a plugin in the sales division's separate organization, she added that organization's ID to her request and received a 404.

This is the expected result on Get Plugin (`GET /v1/organizations/plugins/{plugin_id}`) in the Claude API's Plugins API. The `organization_id` query parameter can point at a different organization only when the key has the `read:org_audit` or `read:compliance_org_data` scope and was created for all of a parent organization's linked organizations; such a key can read that parent's child organizations. Any other key, Lena's included, may pass only its own organization's ID, and naming another organization returns a 404.

To see the sales plugin she needs a parent-wide key of that kind, noting that `read:compliance_org_data` works only while the Compliance API is enabled.